**Q: What do the "determinism" and "citation" tests actually demand of a proposed fraud detector?**

They are the first two of five scrutiny gates that the fraud-detection skill in Anthropic's anthropics/healthcare repository applies before proposing a new deterministic detector. Determinism, gate 1, requires that the pattern be expressible as a SQL predicate over the corpus and reference tables, so that no LLM is needed for the detector to fire. Citation, gate 2, requires that the candidate name a public rule or table that its finding traces to. `PROPOSE-DETECTORS.md` gives NCCI, CFR, state policy and a fee schedule as such rules and tables. Passing both still leaves three gates: the false-positive sweep, non-duplication and reference availability.